**Fetching a single memory version on Amazon Bedrock**

A developer on Amazon Bedrock who needs one memory version, rather than a list of them, puts two IDs in the request path: the memory store's ID and then the version's ID. The request is a GET, and nothing follows the version ID.

```
GET /anthropic/v1/memory_stores/{memory_store_id}/memory_versions/{memory_version_id}
```

This endpoint is in beta. The Claude API reference gives it the title Retrieve a Memory Version, on its Memory Versions (Amazon Bedrock) page.